**Finance asked me whether Anthropic or AWS will invoice us for Claude Managed Agents on Amazon Bedrock. Also, is it production-final yet?**

AWS bills it, and AWS also operates it. Your requests go to Amazon Bedrock, signed with your AWS credentials. As for status, Claude Managed Agents is available on Amazon Bedrock in beta.

One practical point for your engineers: the other Claude Managed Agents guides describe the Claude API, not Amazon Bedrock. Before following one, they should check what differs on Amazon Bedrock. For example, Amazon Bedrock has no environments API, no Skills API and no Files API, and a new agent needs an inference profile ID and an IAM role.